**A feature that takes many steps**

A team lead named Oleg has three jobs this week: add user profiles to an app, rework a tangled module, and look over a teammate's code without altering it. He wonders whether one approach in Claude Code covers them all.

Plan Mode is a good match for each. In this mode, reached by pressing Shift + Tab until the status bar shows plan mode on, Claude digs into the details of the goal before executing on any code. That makes it strong at multi-step implementations toward a feature, like the profiles, and at planning complex changes, like the rework. It also serves for a safe code review, since Claude reads files and runs shell commands to analyze the code but leaves the source files unedited.